**`managed-agents-2026-04-01`**

`managed-agents-2026-04-01` is the beta header used for agent creation in Claude Managed Agents. It does not apply to the Skills API, the separate API for managing custom skill definitions. The Skills API is out of beta and needs no beta header, even though the skills it manages can be attached to agents.